**Q: How do I see which connectors my organization has, using the Anthropic Python SDK?**

Use the beta resource `client.beta.organization.connectors`, where `client` is your Anthropic Python SDK client. It has two methods, and both are reads. `list(**params)` sends GET /v1/organizations/connectors and returns a `SyncPageCursor[BetaConnector]`. `retrieve(connector_id, **params)` sends GET /v1/organizations/connectors/{connector_id} and returns a single `BetaConnector`.

```python
# A page of the organization's connectors
page = client.beta.organization.connectors.list()

# One connector, by its ID
connector = client.beta.organization.connectors.retrieve(connector_id)
```

Call `list` when you want the collection and `retrieve` when you already hold a `connector_id`. There is no `create`, `update` or `delete` method on this resource, so `retrieve` and `list` are the whole set of direct calls.